Medkit, Bedirhan Keskin's medical training tool and the first-place winner of the Built with Opus 4.7 hackathon, was built across four separate Claude Code sessions. One handled the voice engine, one content generation, one the 3D game layer and one the core app. Keskin kept each session's context clean and progressed on all four at once. He worked almost entirely by voice, an approach described as "talk, don't type."